Five product squads at a property-management software company each got their own slice of the Claude API account. A provisioning script gave every slice a generous requests-per-minute number. Added together, the five numbers exceed the company's total, and one is higher than that total all by itself. The script's author wonders what is really enforced.

Those slices are workspaces, and two Claude Platform rules settle the question. First, organization-wide limits always apply, even if the workspace limits add up to more. Five generous workspace limits don't multiply what the organization can use. Second, when the Rate Limits API receives a workspace rate limit above the organization's, it stores that value but enforces the lower of the two.

A stored number is therefore not proof of capacity. The Rate Limits API also reads the current organization and workspace rate limits, so the script can compare both before reporting what a squad gets.